**Q: I wrote my own `pdf` skill, and Anthropic's `pdf` skill syncs from claude.ai too. How do I run Anthropic's version in Claude Code?**

Type `/` followed by the synced skill's full name:

```text
/anthropic-skills:pdf
```

This approach works for any skill synced from your claude.ai account that shares its name with another Claude Code command. To find a full name, open `/skills` in your terminal and read the skill's row labeled `claude.ai sync`. The full name is necessary here because typing the shared name, `/pdf`, in your terminal runs your local skill instead of the synced one.